Links that should open outside an MCP-app widget fail when written the usual way. The host's iframe sandbox has no `allow-popups` permission, which leaves both `window.open()` and anchors with `target="_blank"` without effect. The request has to go through the host, and on an anchor element `el` that means calling `e.preventDefault()` in a click listener and then passing `el.href` along. The method for this, per the `build-mcp-app` skill in Anthropic's mcp-server-dev plugin, is `app.openLink` on the widget's `App` object.

```js
// ✗ blocked
window.open(url, "_blank");

// ✓ host-mediated
await app.openLink({ url });
```